**Q: Why would the /math-proof:siege judge reopen old answer files when it already keeps a running summary of everything?**

Because of the retrieval rule in the math-proof plugin's siege skill. The rule holds that the running summary is a compression, and that it can drop or even invert what a result actually said. So whenever the judge relies on or contradicts a prior result, it first reads that result's answer file and works from its actual content rather than the summary's paraphrase. This covers four places: rewriting the summary, writing a line in the ledger of claims, choosing the round's target, and deciding to conclude.